**Month-over-month connector growth for late 2026**

*I'm preparing October, November and December 2026 connector trends from the Claude Enterprise Analytics API. We run Cowork sessions in the cloud. Anything that would distort the comparison?*

Two break points fall in that period, and totals shouldn't be compared across either:

- **November 9, 2026:** `connectors_used_count` rises.
- **December 14, 2026:** `distinct_connectors_used_count`, `distinct_user_count`, and `unclassified_call_count` can rise.

Before each date, the affected numbers leave out most connector activity from cloud sessions, meaning Cowork sessions that run in Anthropic-managed environments. Earlier dates are not restated, so these increases occur with no change in use. Split each metric's trend at its own date and compare only periods that fall on the same side.